Picture an administration tool for a Claude Console organization that does two jobs through the Admin API on Claude Platform: it manages federation issuers and it invites members. Neither a Console Admin API key nor an organization-scoped personal or service account key works for the federation issuers, and the same holds for service accounts and federation rules. Inviting a member is a sensitive action, which by default has the same restriction in a Console organization. The credential that fits both jobs is an access token with the `org:admin` scope.